A qualified yes on zero data retention (ZDR) and a plain no on HIPAA: those are the answers for a `/v1/messages` call in which Claude is equipped to retrieve webpages or PDFs. The ZDR answer comes with two conditions. Covered Models are subject to restrictions, and Legacy ZDR and EFS ZDR exclude tool versions from `web_fetch_20260209` onward by default, since these filter fetched content with code (dynamic filtering). The HIPAA answer is simply "Not eligible." This pair of statuses belongs to the web fetch tool, `web_fetch`.